**Q: For a security review: what exactly do `"project"` and `"local"` in the Agent SDK's `settingSources` pull in from the working directory?**

Each value loads a settings file from the working directory, which is the one passed in the `cwd` option, and can lead to commands running when the session starts.

* `"project"`: the session loads `.claude/settings.json`, runs that file's `SessionStart` hooks, and can start the MCP servers in `.mcp.json`.
* `"local"`: the session loads `.claude/settings.local.json` and runs that file's `SessionStart` hooks.

Omitting the `settingSources` option also lets a session run commands from the working directory at startup, and the project configuration loads with no trust dialog. In the Python SDK, the option is spelled `setting_sources`.